**Note to a new teammate: same configuration, different behavior on self-hosted Claude Managed Agents 0.20.0**

You asked why our 0.18.0 settings can't be copied to release 0.20.0 unread. Three of them mean something different there.

The first is `OTEL_LOGS_EXPORTER`, which 0.18.0 paid no attention to. On 0.20.0 it controls export of the server log, and only three values are accepted: `otlp`, `console`, and `none`. Any other value keeps the server from starting. We don't want the server log exported, so we unset the variable in the new release's configuration.

Next is trace export, which we do use. For a deployment that exports traces, a 0.20.0 server forwards two of the caller's headers, `traceparent` and `tracestate`. The second one is the change. The work falls on the systems that the server talks to: list each MCP server and model gateway, find out whether it rejects unknown headers, and have `tracestate` allowed wherever it does.

Custom headers in `inference.headers` are the third. Release 0.20.0 reads `_` in a name as `-`, and it doesn't start if the resulting name is reserved. Our file contains `x_api_key`. The server would read it as `x-api-key`, a reserved name, so that entry gets deleted.

For your checklist:

- Unset `OTEL_LOGS_EXPORTER`.
- Get `tracestate` allowed on strict MCP servers and model gateways.
- Delete `x_api_key` from `inference.headers`.

Do this while 0.18.0 is still running, and make the settings edits in the 0.20.0 files only.